**Q: I'm new to this. I called Claude from Python and assumed `message.content` would be a string with the answer, but it isn't. How do I get only the words?**

In the Anthropic Python SDK, `message.content` holds a list of content blocks. Each block has a `type`, and Claude's written answer sits in the `text` attribute of blocks whose type is `"text"`. Walk the list, test the type, and print the matches:

```python
import anthropic

client = anthropic.Anthropic()

message = client.messages.create(
    model="claude-opus-5-6",
    max_tokens=1000,
    messages=[{"role": "user", "content": "Suggest a name for a bakery."}],
)

for block in message.content:
    if block.type == "text":
        print(block.text)
```

The `if block.type == "text"` line means that `block.text` is read only from text blocks. The Claude API quickstart uses this same loop.